**Q: I updated Claude Code and now every Bash command asks for permission, even though I have the sandbox on. Wasn't the whole point of sandboxing that it skips the prompts?**

That changed in Claude Code 2.1.325 (November 13, 2026). The release made sandboxed Bash commands go through the normal permission flow by default, so turning the sandbox on stopped being enough to skip prompts. To keep sandboxed commands running without asking, set `sandbox.autoAllowBashIfSandboxed: true`.

There is one condition for organizations. If managed settings are what turn the sandbox on, the 2.1.325 release note said to put `sandbox.autoAllowBashIfSandboxed: true` in the highest-ranking managed source to keep commands prompt-free. In that setup, the setting belongs wherever that top-ranked managed configuration is kept.